A junior developer at a real estate firm is automating Zoom meetings for virtual property viewings. Zoom rejects the request and points at both the meeting's start and its kind:

```json
{
  "code": 300,
  "message": "Validation Failed.",
  "errors": [
    {
      "field": "start_time",
      "message": "Invalid field."
    },
    {
      "field": "type",
      "message": "Invalid field."
    }
  ]
}
```

Both fields appear among the common field errors in the REST API common-errors reference of the partner-built Zoom plugin for Claude. An "Invalid field" error on `start_time` means the format is wrong, and the fix is to use `yyyy-MM-ddTHH:mm:ssZ`. On `type`, the same message means an invalid meeting type, and the fix is to use 1, 2, 3, or 8. The developer reformats the time to that pattern and chooses one of those four values.